**QSS for Zoom quality data**

QSS is the push-based option that the rate-limiting guide of the Zoom plugin, in Anthropic's knowledge-work-plugins repository, recommends for Zoom Quality of Service data. It takes the place of polling the Reports API. According to the guide, QSS streams telemetry via webhooks/WebSocket, pushes data 4-6 times per minute, and drastically reduces API call volume.